The Sonatype Guide plugin for Claude Code authenticates with an API token. Users get the token from guide.sonatype.com and set it through an environment variable, whose exact name is:

```
SONATYPE_GUIDE_TOKEN
```

The token is the plugin's means of authentication for its connection to Sonatype's hosted MCP server.